**How to review the Claude for Microsoft 365 security controls as a Claude Enterprise admin**

These steps apply to admins of a Claude Enterprise organization. They rely on an update that Anthropic published in the Claude changelog on December 16, 2026, which extended the Claude Enterprise security center to show the security controls for Claude in Excel, Word, PowerPoint, and Outlook. Those controls are known as the Claude for Microsoft 365 controls.

**Step 1: Open the right page.** Go to Organization settings, then to Security posture. Anthropic gives the path as Organization settings > Security posture, and the Claude for Microsoft 365 controls are shown there.

**Step 2: Go through the four areas.** Each area that the controls cover is a separate thing to review:

- Check who has access to Claude for Microsoft 365.
- Check whether Claude can work across Office apps.
- Look at what the controls show for code execution.
- Look at what the controls show for Microsoft Purview sensitivity labels.

**Step 3: Read them with your other settings.** The security center presents the Microsoft 365 controls alongside your organization's other Claude settings, so both can be reviewed together.

As an example, an admin who is asked whether Claude can work across Office apps in their organization would open Organization settings > Security posture and find the answer among the Claude for Microsoft 365 controls. A question about who has access would lead to the same page.